Getting past Google's consent screen on the way into the Claude Console for Claude Models on Google Cloud (Anthropic managed) depends on two choices. One is the account: it should be the Google account you use in the Google Cloud console. The other is a checkbox, if Google shows one; the Claude Console can't connect and prompts a retry when it stays empty. Its label reads **See, create, edit, and delete your Anthropic-managed Claude Platform resources**.